**Wealthbox connector for Claude: which tools create or add things?**

The Wealthbox connector's Claude marketplace listing shows twelve tools whose names begin with Add or Create. Two are Add tools: `AddRelatedContact` and `AddTag`. The other ten are `CreateComment`, `CreateContact`, `CreateCustomObject`, `CreateEvent`, `CreateNote`, `CreateOpportunity`, `CreateProject`, `CreateTag`, `CreateTask` and `CreateWorkflow`. Tags therefore appear twice, once in `CreateTag` and once in `AddTag`. These names line up with abilities the listing describes for Wealthbox, a CRM for financial advisors and wealth management firms, such as adding notes, creating tasks, adding comments and tags, and linking related contacts together.